The browser use tool in the Claude API carries a rule for turns in which Claude makes several calls: you must stop at the first one that fails. If you drive the beta browser toolset from the Python or TypeScript SDK in your own loop, without the tool runner, enforcing that rule is your code's job. Once a call fails, don't execute the calls that follow it in that turn. Each of them still receives a `tool_result` block, so it's answered without being run.